Competitive intelligence and drug development tracking often begin with a funder's name. An analyst might tell Claude, "What Phase 3 oncology trials is Pfizer currently running? Show their cancer pipeline", which combines a company, a condition and a phase. Institutions such as "NIH" or "Mayo Clinic" work as funder names too. In Claude's ClinicalTrials.gov connector, the tool that gathers every trial a company or institution funds, narrowed by condition and phase when needed, is `search_by_sponsor`.